A construction project coordinator works closely with a site superintendent whom everyone calls by two different nicknames. He wants Claude to have a full picture of this colleague in one place.

The memory-management skill in Anthropic's productivity plugin has a template for person profiles at `memory/people/{name}.md`. It opens with "also known as" names, role, team and who the person reports to, as in the skill's sample:

```markdown
# Todd Martinez

**Also known as:** Todd, T
**Role:** Finance Lead
**Team:** Finance
**Reports to:** CFO (Michael Chen)
```

Three sections follow. Communication covers habits such as "Prefers Slack DM" and the best time to reach someone. Context covers responsibilities, and Notes holds personal details like "Cubs fan, likes talking baseball." The coordinator lists both nicknames on the first line and fills in the rest.